**Q: What's the ongoing upkeep once On-Call Kit setup is done?**

A: Life after setup in Anthropic's On-Call Kit (anthropics/oncall-kit) is three loops running at three speeds. The per-incident loop goes triage → verify → log. The weekly loop covers the handoff with on-call health, a drift check, and promotion PRs, which move recurring patterns from `lessons.md` into the playbook reference files. The quarterly loop is replay re-validation, which replays past incidents against the playbooks again, especially after infrastructure changes. According to the kit's README, the team's time goes to reading the handoff and merging small PRs, while the judgment calls stay with humans.